**Does using the Files API change my upgrade?**

*Question:* We turned on the Files API and built our own sandbox image for self-hosted Claude Managed Agents on Kubernetes. I figured these were just settings that carry over with the values files. Is the standard procedure enough?

*Answer:* It isn't, because both are customizations that need the additional steps for customized deployments while you prepare the new release. On Kubernetes, four things trigger those steps: the egress gateway, your own sandbox image, the Files API, and a separate database role for migrations. Docker Compose has a shorter list: agent identity, or a separate database role for migrations. The separate migration role is the only item that appears for both platforms. Any one item on your platform's list is enough to require the extra steps.